`async_tools`, set to `{"type": "enabled"}`, is one of three fields in the minimal cURL request that starts a Claude Managed Agents session (beta `managed-agents-2026-04-01`). The other two are `agent`, which references an existing agent, and `environment_id`, such as `env_abc123`. The response's `id` is the session ID.

```bash
HEADERS=(
  -H "Content-Type: application/json"
  -H "x-api-key: $ANTHROPIC_API_KEY"
  -H "anthropic-version: 2026-10-21"
  -H "anthropic-beta: managed-agents-2026-04-01"
)

curl -X POST https://api.anthropic.com/v1/sessions \
  "${HEADERS[@]}" \
  -d '{
    "agent": { "type": "agent", "id": "agent_abc123", "version": 1 },
    "environment_id": "env_abc123",
    "async_tools": { "type": "enabled" }
  }'
# -> { "id": "sesn_abc123", ... }
```